A linked cloud account on Claude Platform, which is an AWS account, Google Cloud project, or Azure subscription that an organization has proved it administers, can be linked to one organization at a time. Only Anthropic can unlink the account or move it to another organization. The organization that created the link can't perform either action itself.